Norwegian Bank Investment Management (NBIM), manager of Norway's sovereign wealth fund, went through a cultural change with its Claude deployment that reached beyond the workplace. According to Anthropic's financial services guide to building autonomous AI agents, the transformation has been so complete that employees bring Claude home, where they use it for personal tasks and even to help their children with schoolwork.